**`ThemeStyle`**

`ThemeStyle`, found in the types for your Claude Code build, gives the format and range of every value in the message `style` object that a mod passes to `$.theme.set`. Sizes in that object are numbers of points, as in this JavaScript:

```javascript
const style = { Text: { fontSize: 15, lineHeight: 22 } }
```

The style applies to messages in the Desktop app's Code tab and requires Claude Code v2.1.329 or later there.